**Q: So with SMART on FHIR, a 401 means my token itself is bad and a 403 means I'm asking for something I'm not allowed. Is that the split?**

That matches the common errors listed in `smart-auth.md`, the authorization reference in the `fhir-developer` skill of Anthropic's Claude for Healthcare plugin. A `401` with `invalid_token` means that the token is expired, malformed or revoked.

The `403` status covers two cases, and the error name tells them apart. `insufficient_scope` means that the token is valid but lacks a required scope, the permission string such as `patient/Observation.rs` that grants an action on a resource. `access_denied` means that the requested resource is outside the patient compartment.